**Backing out of a dead end**

Omar, a firmware developer, has spent ninety busy minutes in Claude Code on an approach that won't work. He wants to return to the point before it began, and he assumes that such an old turn must be expensive to go back to.

`/rewind` truncates the conversation back to an earlier turn. The remaining history is the same content the prompt cache was built from at that point, and the system prompt and project context are unchanged, so the next request hits the earlier cache entry. The entry is still warm even when that turn is older than the TTL, the time to live that sets how long a gap the cache survives. Every turn since then read through that same prefix and kept it alive. If Omar also restores file checkpoints alongside the conversation, that has no separate effect on the cache.